**How do I actually use the CKEditor plugin for Claude? What do I type?**

You ask Claude for help with any CKEditor task, and the plugin guides the process. The plugin's listing in the Claude marketplace suggests prompts for installing, configuring and fixing CKEditor 5, the rich-text editor:

- "Add CKEditor 5 to my React app"
- "Set up CKEditor with premium features in my Next.js project"
- "Configure the CKEditor toolbar with image upload and markdown support"
- "Troubleshoot my CKEditor integration — the editor isn't rendering"

These range from a first installation to debugging an editor that will not display.